**Workspace ID placement: AWS vs. Google Cloud**

I maintain a script that deletes Claude environments on both clouds. Can I pass the workspace the same way on each?

**Answer:** Anthropic's examples for the beta Delete Environment endpoint handle it differently. On Claude Platform on AWS, the workspace goes in a header, and the path stays short:

```
https://aws-external-anthropic.$AWS_REGION.api.aws/v1/environments/$ENVIRONMENT_ID
anthropic-workspace-id: $ANTHROPIC_AWS_WORKSPACE_ID
```

With Google Cloud (Anthropic managed), the project and the workspace ID are segments of the URL, and the example sends no workspace header:

```
https://claude.googleapis.com/v1/projects/$ANTHROPIC_GOOGLE_CLOUD_PROJECT/locations/global/workspaces/$ANTHROPIC_GOOGLE_CLOUD_WORKSPACE_ID/invoke/v1/environments/$ENVIRONMENT_ID
```

So give your script two branches: one that adds `anthropic-workspace-id` for AWS, and one that builds the project and workspace into the path for Google Cloud. Both send `DELETE` with `anthropic-version: 2026-10-21` and `anthropic-beta: managed-agents-2026-04-01`.